**From demo to production: the settings in the keep-tail compaction example**

Anthropic's Python SDK example of keep-tail compaction, the beta Claude API pattern that summarizes older turns and resends recent ones verbatim, begins with these declarations:

```python
from anthropic.types.beta import BetaMessageParam

COMPACT_AT_TOKENS = 2000
SYSTEM = "You help design a recipe app's data model. Keep answers short."
KEEP_TURNS = 2

history: list[BetaMessageParam] = []
```

**`COMPACT_AT_TOKENS`** is the conversation size above which the program compacts. The value 2000 exists so that a handful of short questions is enough to see compaction happen. Replace it with a number near the input budget that your application really works with.

**`KEEP_TURNS`** sets the length of the verbatim tail. It is an ordinary program constant and is never sent to the API, which has no parameter for choosing kept turns; the program uses it to compute its own cut point. Raising it has a cost, because kept turns are resent to Claude at full length and each one reduces the space that compaction recovers.

**`SYSTEM`** is passed as `system` on every call, the compaction call included. The model, `claude-opus-5-6`, is likewise identical across both kinds of call. Only the output limit differs among these settings: chat calls use `max_tokens=8192`, and the compaction call uses `max_tokens=16000`.

**`history`** is typed as a list of `BetaMessageParam`. Replies enter it complete, through the line below, rather than as extracted text:

```python
history.append({"role": "assistant", "content": response.content})
```

Storing the full content suits the requirement that kept turns be resent exactly as they are, with their thinking blocks.